Validation of a customer-managed encryption key (CMEK) on Claude Platform on AWS is implicit and has no step of its own. It happens when the AWS KMS key is attached to a workspace, because the attach call performs an encrypt/decrypt round. A key policy problem therefore surfaces at attach time rather than at registration. Both registering and attaching can be done in the Claude Console or through the external key endpoints, which IAM actions authorize.